**A download link that lasts 24 hours**

Twenty-four hours is all the time available to fetch the file, and the link might not work a second time, so the download should happen immediately. This applies to the records copy that a company takes before it leaves Claude Enterprise, for instance when migrating to Claude Desktop on 3P (Claude Desktop on a third-party provider). The copy is produced by an organization export, a task reserved for the Primary Owner; an Owner cannot run it.